Four boxes appear on screen while a developer registers her Azure key for a museum audio-guide writer, and she is tempted to paste Anthropic's application ID into the last one because it is labeled **Client ID**. She should leave that box empty.

The key details dialog for an Azure Key Vault customer-managed encryption key (CMEK) is filled in the same way on Claude Platform and Claude Enterprise. She first compares the **Organization tag** displayed in the dialog with the tags on her key, since verification fails without that tag. Then she enters the **Vault URI**, **Key name** and **Tenant ID**, skips **Client ID** and clicks **Add**. On Claude Enterprise, adding the key can't be undone, so it is worth checking the values before that click.